The create-invite endpoint for Claude Enterprise, `POST /v1/organizations/invites` in the Admin API, rejects an email address that the organization already knows in either of two ways. One is that a pending invite exists for the address. The other is that the address belongs to a current member. Both cases return status 400, and the error names the existing resource, so the caller can tell which invite or member is in the way.